**Using an API key with the `ant` CLI, and swapping it for one run**

Rather than sign in through a browser, Anika wants the `ant` CLI to use a key while she drafts captions for an astronomy-club newsletter. Occasionally she also needs a single command to run with a second key, and she has been re-exporting the variable back and forth to do it.

Alongside interactive sign-in with `ant auth login`, the CLI accepts an API key from the `ANTHROPIC_API_KEY` environment variable. Keys come from the Claude Console at https://platform.claude.com/keys/api-keys.

```bash
export ANTHROPIC_API_KEY=sk-ant-api03-...
ant models list
```

For the occasional exception, she passes `--api-key-stdin` and pipes the second key to the command. That overrides the key for that run only, so there is nothing to change back. If a key is a personal or service account key scoped to the organization, she also specifies a workspace with `ANTHROPIC_WORKSPACE_ID` or `--workspace-id`.